A cost of capital figure in a discounted cash flow valuation can go wrong in five common ways. The risk-free rate may be something other than the current 10-year Treasury, which is required. Book values may be mixed with market values in the capital structure. Equity beta may be used incorrectly where asset or unlevered beta belongs. The cost of debt may carry the wrong tax rate, and a net cash position may not be distinguished from net debt. This list of WACC (weighted average cost of capital) errors comes from the dcf-model skill in Anthropic's anthropics/financial-services repository.